According to Anthropic's 2026 Agentic Coding Trends Report, the gap between early adopters and late movers in agentic coding is widening. The report points to human oversight as one factor. It says organizations that figure out how to scale human oversight without creating bottlenecks are better positioned to maintain quality while moving faster.